Keeping a tool loop going past the context window, with no code that picks the moment to trim history, calls for automatic summarization. The Claude API can summarize the conversation when it reaches a token count that you can set, and the beta SDK tool runner then resends the summary on its own. This is compaction at a token threshold. Setup takes two things: a `compact_20260112` entry in `edits` under `context_management`, and the `compact-2026-01-12` beta, passed at runner creation since it isn't added for you.